An engineering manager inherits an old codebase and a review queue that never empties. Before proposing automation to her director, she looks for evidence that engineers at a large company have built their own helpers for chores like these.

Anthropic reported on November 9, 2026 that teams at JPMorganChase were modernizing legacy systems, meaning older software still in use. The same article, which covered the firm's expanding use of Claude and Claude Code, said JPMorganChase engineers were building their own agents. It named two kinds: pull request review agents, for checking proposed code changes, and self-healing agents. According to Anthropic, the engineers were also sharing what works. The manager can point to that pattern of engineers building agents themselves and passing along their results.